**Q: I assumed the result of an MCP `subscriptions/listen` call would contain a summary of the subscription or maybe a batch of leftover events. What's really in it?**

A: Very little. In Model Context Protocol (MCP) version 2026-07-28, `SubscriptionsListenResult` signals that the subscription has ended gracefully, and it has two required fields: `resultType`, a string that tells the client how to parse the result, and `_meta`, a `SubscriptionsListenResultMetaObject` that identifies the stream being closed. Beyond those, the body is empty:

```json
{
  "resultType": "complete",
  "_meta": {
    "io.modelcontextprotocol/subscriptionId": "listen-1"
  }
}
```

The events themselves come earlier, as notifications on the long-lived stream that the request opened. A server implementing this result needs to supply both fields.